A dog groomer has pasted the same cheerful line under every good review for months. A friend scrolling her page remarks that it looks as if a machine wrote them.

The review-reputation skill in Anthropic's Small Business plugin warns about this effect: a copy-pasted "Thanks for the 5 stars!" under fourteen reviews in a row tells every reader that the responses are automated. For positive reviews, the skill calls for a reply that is short, specific, and clearly written by a person, thanking the customer for the thing they actually mentioned. Its example reads:

> Thanks Dana. Marcus said the crawlspace was a tight one — glad it's running right. Give us a shout when it's time for the fall check. — Ray

For the groomer, a customer who praised her patience with a nervous terrier would be thanked for that detail.